# Questions about organization skills in Claude Team and Enterprise

**How do I tell which skills came from an owner?**
Open Customize > Skills in Claude. Owner-provisioned skills, meaning those an owner distributed to the whole organization, carry a visual indicator that sets them apart from other skill types.

**Can I see what a skill does before relying on it?**
Yes. Click any skill in Customize > Skills to preview its description and contents.

**I'm not an owner. Can a skill I built reach the organization library?**
It can if the Publishing setting is on, in which case any user may publish. A published skill appears in the organization library. When Publishing is set to "Requires review," an owner has to approve it.

**Can I remove a skill someone published to the organization?**
That depends on how an owner offers the item. There is no single rule for published skills.

**What about a skill a colleague sent just to me?**
A skill shared peer-to-peer sits in your "Shared with you" section. Any user can share this way when sharing is enabled, without owner approval, and you can either disable it or delete it.

**As an owner, where do I find everything we've provisioned?**
Go to the "Inventory" tab in Organization settings > Plugins & skills. Filter **Source** to "Your organization" and **Type** to "Skills," or search for the skill's name.

**How do I withdraw one of those skills?**
At the end of its row, click the menu button and choose "Remove from library." After that, it disappears from users' skills lists in Customize > Skills.